Long interview-analysis sessions at a market research firm run on Claude Haiku 5.5, using a shared request template with options for managing old reasoning in the history. An analyst added a fast mode that skips reasoning, and that mode fails with a 400 error while the normal mode works.

The cause is a conflict between features on the Messages API. With thinking turned off, here through `thinking={"type": "disabled"}`, two things are rejected: thinking block clearing, and the `block_binding` field that belongs to preserved thinking. Either one in the request returns a 400 error.

Fast mode therefore needs its own template that omits both. The `thinking` object itself takes no field besides `type` when thinking is off. If the firm wants to keep those options, it can leave thinking on and lower effort instead, which also gives faster and cheaper responses.